**What follows a passing MCP tunnel setup rerun**

A setup rerun on a Claude Enterprise MCP tunnel has a follow-up once it passes, on Helm, Argo CD and Docker Compose alike. If setup interrupted an install or another procedure, finish that install or procedure. If setup passed and interrupted nothing, check whether to switch to a certificate authority (CA) that setup added.